**Where cosine similarity fits in evaluating Claude's legal summaries**

Two summaries of the same contract can use different words and still convey the same meaning. An evaluation of Claude API legal summaries can detect this by working with vectors: embeddings are created for the summary that Claude generated and for the reference summary, and then the two are compared. Cosine similarity is a common choice for the comparison. The higher the score, the stronger the indication that the reference's meaning and context were preserved despite changes in wording. This metric goes by the name contextual embedding similarity.